**Worked Example: Matching Kotlin Tasks to Kotlin LSP Plugin Features**

A developer has set up the Kotlin LSP plugin for Claude Code and has already installed the Kotlin LSP CLI, the command-line program that the plugin requires. The developer begins working on a Kotlin file in Claude Code. The plugin activates on its own at that point and provides code suggestions, error diagnostics and refactoring capabilities during development.

Each task in the session corresponds to one of the key features named in the plugin's marketplace listing.

1. The developer wants to understand unfamiliar code. Semantic highlighting and documentation hovers are the relevant features.
2. The Kotlin code calls into a Java class. The plugin's navigation covers both Kotlin and Java sources.
3. New code has to be written. Code completion applies here.
4. An edit introduces a mistake. On-the-fly diagnostics exist for this case, and code actions with quickfixes and inspections address the repair.
5. A function has a misleading name. Rename refactoring is the matching feature.
6. The import statements have become untidy. Import organization handles them.

All of these capabilities trace back to JetBrains. The plugin is powered by that company's official Kotlin Language Server, a program that analyzes Kotlin code on behalf of a development tool, and the listing states that the plugin uses technology from IntelliJ IDEA.